**Q: We send Claude Code telemetry to our own OpenTelemetry collector. I saw `[3P telemetry] OTEL diag error` in the logs, but the collector looked healthy. What was failing?**

It may have been Anthropic's telemetry export and not yours. Before Claude Code 2.1.248, failures in the Anthropic telemetry export were logged as `[3P telemetry] OTEL diag error`, a label that could be mistaken for your OTel collector failing.

Version 2.1.248 (August 27, 2026) changed this. Those failures were moved to debug level and relabeled `[Anthropic telemetry]`, specifically so they wouldn't be confused with a problem in your collector. On 2.1.248 or later, a line tagged `[Anthropic telemetry]` refers to the Anthropic export. If you saw the old label on an earlier version, updating makes the two cases easier to tell apart.